An operations analyst is designing a dashboard tile that shows the health of his company's encryption key as Anthropic sees it. His draft has three colors: green for working, red for broken and amber for "took too long." He needs to know which values will drive them.

The tile would read from Validate External Key, a beta organization endpoint of the Claude API. Its `status` field has only two values. It is `"success"` when the encrypt/decrypt roundtrip against the configured key in the customer's KMS (key management service) succeeded. It is `"failure"` when the roundtrip failed or timed out; Anthropic waits up to 30 seconds for the result. A timeout has no status value of its own, so `status` alone can drive green and red but not amber. For detail on a `"failure"`, the tile can display the message in the `error` field.